**Q: Go developer here. Which field on the external key should I inspect after `key_profile_mismatch`, and is deleting the key always an option?**

Inspect `UserProfileID`. That is the Go and C# name for the external key's `user_profile_id`, which Java calls `userProfileId` and PHP calls `userProfileID`. The `key_profile_mismatch` error can appear when a platform offering Enterprise Frontier Safeguards (EFS) attaches a customer's key.

The delete-and-re-add fix depends on two conditions:

- The key's user profile ID is wrong or missing.
- No workspace uses the key.

When both are true, you can delete the external key and add the customer's key again. Confirm that no workspace uses it before you delete anything.